Resetting a channel in Claude Tag means clearing each of its settings through the Claude Tag API (beta, for Claude Enterprise organizations only), which keeps the Slack channel's sessions and memory. The reply mode is the exception: it can't be cleared, so leave it out. The request may return `runner_pool_restricted`. In that case, send it again without the environment setting.